**What's the overall process for getting Transcripts into an S3 bucket we own?**

*We have Enterprise Frontier Safeguards and I want the short version before I plan the work.*

It takes two steps with Enterprise Frontier Safeguards (EFS), which is in beta. First, check that the bucket in your cloud account is able to receive Transcripts and Safety Cases. Second, select that bucket for the workspace whose data you want delivered.

Plan for both kinds of data from the start. A workspace's Transcripts and its Safety Cases are written to the same bucket, and EFS offers no way to take one while declining the other. Asking for Transcripts means that Safety Cases arrive too, and the reverse also holds.